**Token counting endpoint with a browser toolset**

The token counting endpoint estimates a Claude API request's tokens before the request is sent, and it works for requests that declare `browser_toolset_20260801`, the browser use tool. Its result is an estimate. The exact count arrives afterward in the `usage` object of the Messages API response. Either one gives a figure specific to the request, where the published overhead of about 6,600 input tokens for default members is approximate.